**Which models can return classifier refusals on plain Amazon Bedrock, not bedrock-runtime?**

Eight models have them through the Messages API, with the status Available: Claude Fable 5.1, Claude Mythos 5.1, Claude Fable 5, Claude Mythos 5, Claude Opus 5.5, Claude Opus 5, Claude Sonnet 5.5 and Claude Haiku 5.5.

A classifier refusal is the response you get when a safety classifier, a check that runs on requests and responses, declines the request. It arrives as HTTP 200 with `stop_reason` set to `refusal`, so check that field before reading the content. This list applies to the platform called Amazon Bedrock. Amazon Bedrock (bedrock-runtime) is a separate platform with its own set of models.